**A conversation about moving a chat feature into a nightly job**

Two engineers at a catalog company discussed reusing their Resumable Messages code. Their chat assistant calls `claude-opus-5-5` through the Claude API with the beta header `resumption-2026-10-08`, which belongs to the beta that lets a paused turn be resumed with a token.

*Priya:* The product-description job cuts off long answers too. Can I copy the chat loop into it and submit through the Message Batches API?

*Tomás:* Copying it unchanged is a risk. The Message Batches API is one of the features that has special rules when it's used with Resumable Messages. The SDK is another, so check both sets before porting.

*Priya:* What does the SDK do differently?

*Tomás:* Here is one case. A raw stream doesn't fill `incomplete_content`, the list that shows a block that was cut off. The SDK's streaming helpers move that block out of `content` and into `incomplete_content`.

*Priya:* The job also calls our inventory tool.

*Tomás:* Tools have their own rules under the feature, and message threads have theirs. With client tools, when a response has no `available` token and its `stop_reason` is `tool_use`, you add its `content` to the turn's `assistant` message. Earlier responses in the turn can hold tool calls too, so looking only at the last one isn't enough.

*Priya:* And the budget? I estimated one call per product.

*Tomás:* Redo that estimate. A resumed description is a single turn built from several requests, and the pricing rules for Resumable Messages explain how those requests are billed.

*Priya:* Does chat using it commit the nightly job to it?

*Tomás:* No. A request enables the feature, so we can decide separately for each workload.